# Review: a Claude Code onboarding checklist for a self-serve Enterprise plan

A teammate drafted this checklist for new developers at an organization on a self-serve Claude Enterprise plan:

```
1. Ask an admin to buy a Claude Code add-on for your seat.
2. Reinstall Claude Code, even if you already have it.
3. Run claude and sign in with the company plan.
4. Already signed in with another account? Reinstall.
5. Company account option missing? Run claude update.
```

**Line 1: remove it.** New and self-serve Enterprise plans include Claude Code with every Enterprise seat, so no further purchase is required. Setup has three steps: confirm that the seat includes Claude Code (an Enterprise-only step), install, and authenticate. On this plan, the first step is already satisfied.

**Line 2: make it conditional.** Developers download and install Claude Code for their environment only if it is not on their computer yet. Everyone else proceeds to authentication.

**Line 4: replace it.** A developer logged in through a different account runs `/login` to pick another login method.

**Line 5: complete it.** The update sits inside a four-part sequence that begins with a full logout and includes a complete terminal restart, which the change needs to take effect.

Revised checklist:

```
1. Install Claude Code for your environment, unless already installed.
2. Run claude and authenticate with the company plan.
3. Signed in with another account? Run /login.
4. Company account option missing? Run /logout, run claude update,
   restart the terminal completely, run claude, select the correct account.
```